**The host list on a credential: permission to receive, not to connect**

`networking` on a vault credential in Claude Managed Agents (beta) says which hosts may receive the real secret. It grants the sandbox no network access, so the environment has to allow each of those hosts too. Responses from them reach the sandbox unredacted. For that reason the list should name exact hosts and leave out wildcards, shared-hosting domains and any host that echoes request headers.